Rafael maintains an agent that fills in event registration pages. Sometimes it needs only the controls a visitor can operate. At other times it needs content that sits outside the part of the page currently on screen.

The `filter` input of `read_page`, in the Claude Messages API's browser toolset, decides which elements the accessibility tree includes. Its type is `BrowserReadPageFilter`, which accepts `"all"` or `"interactive"`, and it is optional. That gives three behaviors:

- Omitted: every visible element is included.
- `"interactive"`: only interactive elements are included.
- `"all"`: off-viewport elements are included in addition.

For the controls alone, the input is:

```json
{"filter": "interactive"}
```

For content outside the viewport, it is:

```json
{"filter": "all"}
```

Leaving `filter` out is therefore not the same as passing `"all"`, because only `"all"` adds off-viewport elements.